Two pairs of empty braces in a pull request look unfinished to the reviewer at a home-cleaning marketplace. He leaves a comment asking the author to fill in the missing values for the agent's approval mode and the session option.

Nothing is missing. In the Go SDK for Claude Managed Agents, some options are chosen by pointing a union's `Of...` field at an empty struct, and the choice of field is the setting. These are the two lines he flagged:

```go
// in the agent toolset's PermissionPolicy
OfAuto: &anthropic.BetaManagedAgentsAutoPolicyParam{},

// in the session's AsyncTools
OfEnabled: &anthropic.BetaManagedAgentsSessionAsyncToolsEnabledParams{},
```

The first selects the `auto` permission policy, available from Go SDK 1.72.0, under which a tool call can pause for approval. The event loop answers such calls, with `deny` on unattended runs and never a blanket `allow`. The second turns on async tools for that session.